**Plugins arrived in Claude Enterprise but skills didn't**

After Claude Desktop moves from a cloud provider to Claude Enterprise, an organization may see plugins and plugin marketplaces migrate while skills stay behind and **Settings > Privacy > Import** doesn't list them. The way forward is a manual upload by each user in **Customize > Skills**. This pattern occurs when something other than HIPAA, for example customer-managed encryption keys or zero data retention, has locked off the organization setting **Skill and plugin security scanning**.